**Can an MCP App export scripts at all?**

*I assumed Claude bans every script from MCP App downloads, since my `.js` export got refused. So a Python export button is pointless too, right?*

No, a Python export works. Claude blocks only some script types when an MCP App, the interactive UI that an MCP server renders in Claude, calls `app.downloadFile`. Files ending in `.js` or `.bat` are on Claude's blocked list and are refused. Other script types, such as `.py` and `.sh`, are saved after the user confirms the download. For a request with the `uri` `file:///cleanup.py`, the user sees the **Download file** dialog and clicks **Download** to start saving it. Keep blocked files out of the same request, because one refused file makes Claude refuse all of it.